**Q: We already run vLLM for our models. I believe Ankra's AI agents can use an endpoint like that, and that the Ankra plugin for Claude covers picking it. Correct?**

A: Yes. The Ankra plugin in the Claude marketplace includes a skill called `ankra-ai-agents`, which is for running and governing Ankra's AI agents. Part of its scope is choosing the model provider and catalogue. The options named are Ankra, Anthropic, OpenRouter, or an OpenAI-compatible endpoint such as LiteLLM or vLLM. Your vLLM deployment falls under that last option, the OpenAI-compatible endpoint.